**Startup checks, rehearsed by hand before an upgrade**

Startup checks stop a self-hosted Claude Managed Agents sandbox on Kubernetes from starting when it can connect to an address that should be blocked. Before upgrading in `closed` or `gateway` egress mode, rehearse them from a running sandbox pod in which no session has run a command:

```bash
kubectl -n cma exec <pod-name> -c worker -- nc -z -w 3 <address> <port> && echo reachable
```

Repeat the command for each address and port that your mode tests, such as `169.254.20.10` (NodeLocal DNSCache) on port 53. Any run that prints `reachable` predicts a failed startup check.